**Since my terminal stays on screen while Claude Code controls my Mac, I assume Claude is reading it in the screenshots too. Right?**

No. With computer use in the Claude Code CLI, Claude sees your macOS screen through screenshots, and the terminal window is left out of them. You can watch the terminal while Claude has full control of the screen, but Claude never sees that window.

The exclusion is a built-in guardrail that needs no configuration. Because the terminal isn't captured, prompts displayed on screen in your session can't feed back into the model. Content in the apps you approve is a separate matter: Claude checks each action and flags potential prompt injection from on-screen content.